The `cold-start-interview` skill of the `employment-legal` plugin (GitHub repository anthropics/claude-for-legal) states its own purpose in one line: employment law is "jurisdictional down to the bone." Its illustration is that the right answer in Texas is the wrong answer in California. For that reason the interview maps the company's footprint, meaning every state and country with employees, and builds an escalation table that knows which rules apply where.